Information that an agent needs does not have to stay inside its context window. It can be saved to a file-based system, fetched again later, and kept from one session to the next. Anthropic, writing about context management for supervisor-led multi-agent systems in the guide "Building Effective AI Agents", recommends this strategy and refers to the tools that provide it as memory tools.